`TaskStartedMessage` is a subclass of `SystemMessage` that the Python Agent SDK emits when a background task starts. A background task is anything tracked outside the main turn. Examples include a backgrounded Bash command, a Monitor watch, a subagent spawned via the Agent tool, and a remote agent. The word "Task" in the class name is unrelated to the rename of the `Task` tool to `Agent`.

```python
def handle(message) -> None:
    if isinstance(message, TaskStartedMessage):
        print("Started:", message.description)
```